A geometry teacher has a few minutes to judge whether leveled versions of his lesson cover the right work, so he asks to see a preview in chat. Anthropic's k12-lesson-differentiation skill, in the anthropics/k12-teacher-skills repository, fixes what that quick draft shows:

- one line reading back the source lesson, standard and grade;
- for each tier (below / at / above), 2–3 bullets on what changes and why;
- the student work at a glance, meaning each tier's actual tasks, enough to skim and judge coverage;
- one line on what every tier shares, the essential question or core task, plus the regroup rule.

The draft borrows its names from the documents it previews. Phases, tasks, tiers and sections are called what the final plan will call them.